Grade 3-4 toxicity is the typical trigger for holding a study drug, and a protocol must then say how long the pause may last; up to 4 weeks is offered as an example rather than a fixed limit. It must also state how many levels the dose can be reduced, whether a reduced dose may be increased again (usually it may not), and which conditions end treatment permanently. These items form the general principles of Section 6.2, which the clinical-trial-protocol skill in Anthropic's anthropics/healthcare repository asks Claude to write when dose modifications are required.